Priya ships her team's web app through Vercel and spends her mornings reading performance traces, logs and metrics in Datadog. She wants to know whether Claude Code could be connected to both services.

The claude-code-setup plugin in Anthropic's claude-plugins-official repository covers both. Its claude-automation-recommender skill includes a reference file, `mcp-servers.md`, that lists common MCP (Model Context Protocol) servers, which extend Claude by connecting it to external tools and services. The file lists Vercel MCP as best for "Vercel deployment and configuration" and Datadog MCP as best for "APM, logs, and metrics."

Priya can ask Claude:

```
"recommend automations for this project"
```

The skill scans her codebase and recommends the top 1-2 automations in each category, MCP servers among them. It is read-only, so it analyzes her files without modifying them.